**Q: I assumed Claude Code posts ultrareview's PR comment straight from my laptop. Is that how it works?**

No, the comment doesn't come from your machine. For ultrareview, the research preview cloud code review started with `/code-review ultra`, Claude Code sends the review's session ID to the Anthropic API. The API then posts that review's stored findings as the comment, through the GitHub account you've connected to Claude.

Posting needs the same claude.ai sign-in as the review itself. It isn't available on third-party providers, and it isn't available when you set the `CLAUDE_CODE_DISABLE_NONESSENTIAL_TRAFFIC` environment variable. You also need Claude Code v2.1.227 or later and a pull request on `github.com`, and you have to choose to post on that run.